Part 3 of the ai-governance-legal cold-start interview, in Anthropic's claude-for-legal repository, includes a governance tier question. It asks whether AI approval is tiered, with some things approved by the team, some going to legal and some needing the board, or whether it is case by case. If the user didn't upload a use-case registry, the skill closes Part 3 by offering to write a standalone use-case registry and red-lines doc, covering approved, conditional and never, formatted so product teams and PMs can check it before proposing something.